**Our company is on the Team plan. I opened claude.ai/code and got a "Create your first cloud environment" form, but a friend at another company never saw one. Did I do something wrong, and what should I fill in?**

Nothing went wrong. On Team and Enterprise plans, Claude Code web onboarding varies by organization. In some organizations, claude.ai/code creates the **Default** cloud environment for you, so no form appears. When you see the **Create your first cloud environment** form instead, leave its default values as they are and click **Create & finish**. The result is the same Default environment.

A cloud environment is what your Claude Code cloud sessions run in. Default has Limited network access and defines no environment variables or setup script.